Before a museum's digital team reorganizes its image hosting, archivist Tomasz wants a list of the pictures that the team's Claude Managed Agents deployments pull from the web and those that were uploaded ahead of time.

The `anthropic_beta_deployments` data source of the Anthropic Terraform provider, currently in public beta, separates the two cases in the image source of a deployment's initial user message:

```
items.initial_events.user_message.content.image.source.file
items.initial_events.user_message.content.image.source.url
```

The `file` block exposes `file_id` (String), the ID of a previously uploaded file. The `url` block exposes `url` (String), the URL of the image to fetch. Tomasz collects the `url` values to see which web addresses the deployments refer to, and collects the `file_id` values to identify the uploaded files. Both attributes are read-only.